**Q: Is there anything in the Claude marketplace for checking how my LinkedIn ads are set up?**

Yes. LinkedIn Ads Optimizer – Automations.app is a plugin in the Claude marketplace, made by Automations.app, that audits LinkedIn Ads in LinkedIn's Campaign Manager. Its listing names the areas it covers: B2B (business-to-business) pipeline, Lead Gen Forms, targeting, creative, objectives, the Insight Tag, the Conversions API, attribution, budgets and experiments. That list spans what an ad says and who sees it, as well as how results are measured and what they cost. Automations.app describes the plugin's skills as read-only, so it reviews an account rather than changing it.